**I've always assumed the agent reads whatever the API accepts from me as soon as the thread wakes. When isn't that true?**

One case involves an error at restart. Picture a thread in Claude Managed Agents (beta) with async tools that is idle at `requires_action`, with a call waiting on your code. You send a message, or an answer to a different call, and the server starts to run the thread again. If an `exhausted` error from outside a model request comes at that moment (a `session.error` event whose `retry_status` has the type `exhausted`) while a call still waits on you, the thread returns to `requires_action`. Your message or answer stays unread until the thread gets its next input, and the scripts stay open meanwhile.